`RawMessageStreamEvent` is the type of each item read from `client.Messages.CreateStreaming` in the Claude API C# SDK. Its TryPick methods check what kind of event an item is and hand the picked event back through an `out` variable.

```csharp
await foreach (RawMessageStreamEvent streamEvent in client.Messages.CreateStreaming(parameters).CollectAsync(aggregator))
{
    if (streamEvent.TryPickContentBlockDelta(out var delta))
    {
        // delta holds the content block delta event
    }
}
```

Here `parameters` is a `MessageCreateParams` and `aggregator` is a `MessageContentAggregator`. Five more TryPick methods cover the other event kinds.